"Mechanical accuracy" is the phrase the manga startup Orange uses for what traditional machine translation and LLM-based (large language model) translation struggle with. Orange contrasts this with translations that feel natural and authentically capture a character's tone and personality. It credits those results to its Claude-powered agent model, described in an Anthropic case study that mentions Claude 3 Opus and a migration to Claude 3.5 Sonnet.